**Q: In what order do middleware and authentication happen in the Anthropic PHP SDK? I add a header to requests headed for a cloud platform and want to know which comes first.**

Your change comes first and the signature follows. Middleware, the code wrapped around each HTTP request, passes the request on through the closure `$next`. Inside the innermost `$next`, after all middleware has had its turn, the SDK refreshes access tokens and signs or authorizes requests to cloud platforms.

```php
return $next($request->withHeader('x-trace-id', bin2hex(random_bytes(8))));
```

The request produced by this line is signed with the new header already in place, so the edit doesn't invalidate the signature. Signing is also repeated on each call to `$next`, which means a middleware that sends follow-up requests gets each one signed.